A contracts assistant at a small firm wants to mark up supplier agreements with Claude and asks a colleague where the PDF tool actually runs. She has used other plugins that connect to a hosted service and assumes this one works the same way.

The PDF Viewer plugin (`pdf-viewer`), in Anthropic's knowledge-work-plugins GitHub repository, is set up differently. It uses a local MCP server instead of a remote connector. The server is the program behind the plugin's viewing and annotating, and it runs on her own machine, started through `npx`.

In practice, when she types `/pdf-viewer:open` to bring up an agreement in the interactive viewer, the PDF server that handles it is the one running on her computer. She can then use `/pdf-viewer:annotate` to review the highlights, notes, and stamps that Claude proposes, and download the annotated copy from the viewer toolbar.